**Where does outside market research in a /pre-meeting doc come from, and does my client's information go out with the query?**

Outside content comes only from a connected, vetted provider. The /pre-meeting skill in Claude for Financial Advisors bars anything drawn from a web search that Claude chose to run or from its memory. Capital Group is one example of a connected research platform. No client data goes to that platform, because a query consists of the topic alone. Limits apply in the other direction too: a research finding never fills in a missing household, portfolio, plan or meeting fact, and it never becomes a recommendation.